**Handling `tool_use` blocks in a Claude API response**

A `tool_use` block is the part of `response.content` in which Claude requests a tool. When the response's stop reason is `tool_use`, your code walks through the content, picks out each block of that type, and runs the tool given by `block.name` with the arguments in `block.input`. Each output is wrapped as a `tool_result` whose `tool_use_id` is `block.id`. In this Python example, `run_tool` is your own function that executes the tool:

```python
tool_results = []
for block in response.content:
    if block.type == "tool_use":
        result = run_tool(block.name, block.input)
        tool_results.append(
            {
                "type": "tool_result",
                "tool_use_id": block.id,
                "content": result,
            }
        )
```